An application still running a Claude model that is one or two generations older than the current model in the same tier has a cost lever available: moving up. It may also be using a model or effort level that nobody compared with alternatives on an eval. Both findings come from the model and effort check, performed while profiling a Claude API application's cost from its code.